**Losing a pause without anyone lifting it**

An administrator pauses an agent in the afternoon, and that evening the agent is able to work again although nobody unpaused it. On a self-hosted Claude Managed Agents server, one cause is a database restore from a backup taken before the afternoon. Restoring drops every pause request made after the backup, and it drops forced stops made after the backup in the same way.